Moving an application from the Messages API to Claude Managed Agents changes where web fetch is configured. On the Messages API, domain lists and the content cap belong to a tool definition in the request's `tools`. In Managed Agents the tool is already enabled by default, and `allowed_domains`, `blocked_domains` and `max_content_tokens` go on the agent toolset's `web_fetch` entry instead.